Switching off "Let Claude work across apps" for an organization leaves an entry in the Claude Compliance API activity feed. The entry's object is `OrgWorkAcrossAppsDisabled` and its type is `org_work_across_apps_disabled`. Turning the same setting on is logged under a different type, `org_work_across_apps_enabled`. This request narrows the feed to the times the setting was turned off:

```
GET /v1/compliance/activities?activity_types[]=org_work_across_apps_disabled
```